**`sender` on a `poll_event` delivery**

`sender` says who sent an event to a remote session. It appears inside a `delivery` object of type `poll_event` (an event delivered to the session) in the Claude Compliance API's remote session messages response. Its `type` is one of five values:

- `slack_user`, with `user_id`
- `slack_bot`, with `bot_id`
- `subscribed_source`, with `name`
- `server`, when the server itself sent the event
- `unknown`, for a sender this API version does not describe yet

The field is null when the server recorded no single sender, for example on a wake-up, on reactions from several people, or on some bot posts.